**A stored product label that goes stale**

An integration saves `office_agents` for a Claude Enterprise local session from the Claude add-in for Google Slides, last used in September 2026. The user later returns to that session, and the Compliance API now reports `office_agents/google_slides`. The Google-specific values were first recorded on October 5, 2026, and Google add-in sessions last active on or before that day can carry the generic label until they see new activity. The label always derives from the most recent activity, which is why `product_surface` can change.